**I set `limit=5` on the Claude artifacts analytics call, expecting five rows per page, but I got the whole table. Isn't `limit` the page size?**

It is the page size only for grouped queries. On `GET /v1/organizations/analytics/artifacts` (Get Artifact Activity in the Claude API), `limit` sets the maximum rows to return, from 1 to 1000, and defaults to 100. The ungrouped artifact-type cube is finite and always comes back in full, which is why you saw every row. Once `group_by[]` multiplies the cube, `limit` controls how many rows each page holds:

```bash
curl -G https://api.anthropic.com/v1/organizations/analytics/artifacts \
    -H 'anthropic-version: 2026-10-21' \
    -H "Authorization: Bearer $ANTHROPIC_API_KEY" \
    -d 'date=2026-09-01' \
    -d 'group_by[]=user_id' \
    -d 'limit=500'
```